A user's decision made outside a project now holds against two things that could previously reverse it: the settings files inside that project, and plugins. If the user has turned the check off outside the project, it can no longer be switched back on from either place. The check in question is the server-side check of Claude Code's auto mode, and the change arrived in Claude Code 2.1.319.